**Meeting cadence under SEP-2149 (Model Context Protocol)**

SEP-2149, "MCP Group Governance and Charter Template," is a Final process Specification Enhancement Proposal created on 2025-01-15. It imposes no fixed meeting cadence on Model Context Protocol Working Groups (WGs, which produce deliverables) or Interest Groups (IGs, which host discussion). Each group's Leads determine how often it meets, in what format and for how long, guided by current needs and lifecycle stage. A WG close to a specification release may meet weekly. An IG still in early exploration may meet monthly or work primarily asynchronously. The SEP records the design as accepted and does not reflect later changes.